A nurse manager thinks Claude could summarize a busy private care-coordination channel and is about to invite it. She shouldn't, because that channel carries protected health information (PHI). Claude Tag, Claude working in Slack, can read a channel's full history with its own Slack access only where it has been added, and it can't read private channels it isn't in. Never inviting it to a PHI-bearing channel is what keeps that history out of its reach. One exception needs attention: when a member makes their own request and allows it, their personal claude.ai connectors, Slack included, reach whatever that member's account can, which could include her private channel. Claude Tag can also keyword-search public channels from channels that have no guests and aren't Slack Connect channels.